Saving a session's files before they are lost, for example ahead of archiving the session, is a manual job on self-hosted Claude Managed Agents. If the session's container or pod still runs, the files can be pulled straight from it. The alternative is a read-only mount of the session's `/workspace` volume. Archiving can't be undone, and an archived session can lose that volume, so the copy comes first.